**If a smart report in Claude Enterprise shows that someone is stuck on their spend limit, can anyone viewing the report bump it up?**

Not anyone. The limit can be raised directly from the smart report, but only by admins with billing permission. Smart reports are the Claude Enterprise feature that shows what a team gets done with Claude and what that work costs, and Anthropic built this action in for cases where a spend limit is holding someone back. An admin who has billing permission can make the change while looking at the report itself.